**Header values for reading a Claude Tag Slack workspace**

The value `experimental-claude-tag-2026-10-21` and the date `2026-10-21` both appear in the example Claude API request that fetches a Slack workspace connected to Claude Tag. In curl form they are passed like this:

```bash
-H 'anthropic-version: 2026-10-21' \
-H 'anthropic-beta: experimental-claude-tag-2026-10-21'
```

The date goes in `anthropic-version` and the beta name goes in `anthropic-beta`. Both headers are optional on that beta endpoint, Get Slack Workspace, whose path is `GET /v1/organizations/claude_tag/slack_workspaces/{id}`.